Picture a container image for an ECS task that ships with neither the `aws` CLI nor any AWS SDK. That task is not yet ready to federate into the Claude API, and neither is one running without an IAM role attached. The same two checks apply to EKS pods, Lambda functions, and EC2 instances. Both belong to the workload prerequisites of Workload Identity Federation on AWS.